Choosing a token counter for a Claude application comes down to ruling out the tools that give wrong answers. OpenAI's `tiktoken` is out, `gpt-tokenizer` is out, and so is anything similar, because whatever estimate they produce is wrong for Claude models. What remains is the counter that the Claude API provides, which is accurate for the model ID passed to it and should be given the one used for inference. That counter is the `count_tokens` endpoint.